If Claude has remembered something inaccurate about a person's work, that person can correct it directly. The notes Claude carries between chats are open to reading and editing by the user, and the place to do so is Settings, under the part devoted to memory. Asking Claude where that part is located helps when it doesn't turn up. This review applies when Claude's memory is on; it may be off, including by an institution's choice.